**`"disabled"` and `"between_tools"` when you change Claude models**

`"disabled"` and `"between_tools"` are values for the `type` of the `thinking` setting in a Claude request. If your requests use either one, find out which thinking types the destination model accepts before switching a conversation to it. A thinking type that the new model doesn't accept causes a 400 error. This differs from an unreadable thinking block, which the API simply drops without an error.